# Troubleshooting: a task in a Claude Desktop SSH session stopped after you disconnected

**Symptom:** You started a task in an SSH session, where Claude Code runs on a remote machine, and left. On returning to Claude Desktop, you found that the task had stopped or couldn't use a tool.

**Expected behavior:** Closing your laptop, going offline, or quitting Desktop doesn't have to end the task. It can keep running on the remote machine.

Work through these causes:

### The session was archived or deleted
Doing either while Desktop is connected stops the task.

### The remote machine restarted
A restart of the remote machine ends the task.

### A Linux machine ended your processes when the connection closed
Ask the machine's administrator whether the systemd-logind setting `KillUserProcesses` is `yes` and whether it applies to your user. If both are true, your task stops when the SSH connection closes. The fix is for the administrator to exempt your user.

### A Windows machine's SSH server ended the program
Microsoft's OpenSSH Server 9.5 lets the task continue after the connection closes. For any other version, or a different SSH server, keep Desktop connected for as long as the task runs. The exception is a server that you know allows a program to outlive the connection that started it.

### The task survived, but it needed a connector
Connectors from your Claude account work while Desktop is connected to the remote machine. If the task uses one, leave Desktop connected while that work runs.